**Q: Thin answers from Claude even with thinking in use. Rewrite the prompt or change a setting first?**

Change the setting. On the Claude API, the first fix for shallow answers is to raise effort. Effort determines how many tokens Claude spends on the whole response, and that includes how often and how deeply Claude thinks, meaning the reasoning it does before answering.

Prompt work comes second. Once effort is raised, you can steer the thinking from the prompt. You don't need to begin with a "think step by step" instruction, since thinking already does that work. One limit applies at any effort level: thinking adds no facts that Claude lacks.